Diego reviews long diffs between messages and keeps a kitchen timer on his desk to guess whether Claude Code will have to reprocess the conversation when he replies. The Claude Code VS Code extension has a prompt cache clock for this. It is a clock icon in the chat panel's prompt box that estimates how much time the conversation's prompt cache has left before it expires.

The countdown starts from the cache's lifetime, either five minutes or one hour, and restarts with each response that uses the cache.

Diego should know one limit. Apart from compaction, actions that invalidate the cache don't reset the clock, so time remaining on it does not prove that the cache is still valid.